**Q: Is there a way to mimic the MCP Registry's check of my auth file before I try logging in again?**

Yes. For HTTP authentication with the official MCP Registry (in preview), request the file with the same `Accept` header and user agent that the Registry sends, replacing `example.com` with your domain:

```bash
curl -sS -o - -w '\n%{http_code}\n' \
  -H 'Accept: text/plain' \
  -A 'mcp-registry/1.0' \
  https://example.com/.well-known/mcp-registry-auth
```

Ideally, run it from a network other than your own. You want status `200` and a body equal to the proof record (`v=MCPv1; k=...; p=...`) printed by `mcp-publisher login http`. Even a clean result is no guarantee of a successful login, since the Registry makes its fetch from its own infrastructure.